**Design note: planning limits for a deployment on Claude Platform on AWS**

*Context.* A team is deploying a Claude-based service through Claude Platform on AWS and needs to know which limits govern it.

*Rate limits.* The standard Claude API rate limits, which cap request volume over a period of time, carry over to Claude Platform on AWS. Billing and limit management work differently there, so procedures written for a direct Claude API account should be checked before reuse.

*Fast mode.* Claude Platform on AWS does not offer Fast mode, and the design must not depend on it.

*Tier label.* The Claude Console shows **Custom tier** for all organizations on Claude Platform on AWS, regardless of their actual usage tier. Claude Models on Google Cloud (Anthropic managed) behaves the same way. The label invites a misreading, because an organization that is truly on the Custom tier has no monthly spend cap and arranges its limits with an account team. On these two platforms the tier caps remain in force: $500 USD for Start, $1,000 USD for Build and $200,000 USD for Scale, each being the maximum API spend in a calendar month.

*Consequence for the budget.* The plan should assume that the cap of the organization's real tier applies. An organization that reaches its cap has API usage paused until 00:00 UTC on the first day of the following month, unless it requests a higher limit before then. How spend is counted and how the cap is raised are platform-specific, so the team should confirm both for Claude Platform on AWS.